**Where to monitor activity on Claude API keys**

Keeping watch over how API keys are being used is one of Anthropic's recommended security practices for the Claude API, since a leaked key lets an outsider spend on the owner's behalf. The check should be a regular habit. It takes place in the Claude Console, on two pages: platform.claude.com/usage, which is the Usage page, and platform.claude.com/logs, which is the Logs page.